**Checklist, please: testing whether my Claude integration edits conversation history under thinking blocks.**

You're testing the Claude API's prefix check, which invalidates a thinking block when earlier content has changed. Five steps give you a test that is able to fail:

1. From your own code, call a model with preserved thinking, such as `claude-opus-5-6`. On each request, send the beta header `thinking-binding-controls-2026-08-01` and set `thinking.block_binding.prefix_mismatch_behavior` to `"drop_block"`.
2. Use prompts that need thought, and confirm that response one contains a `thinking` block.
3. Fail only on an `input_transformations` entry whose reason is `prefix_binding_mismatch`.
4. Make a deliberate change, for example a `system` prompt on request three only.
5. Verify that `input_transformations` lists the thinking blocks positioned after the change. If it lists none, check that the history holds a thinking block.